**Four items either way**

Whichever way a tunnel stack gets its credentials, you collect four items before deploying it for an MCP tunnel on Claude Platform (research preview). Two never change: the `tnl_...` tunnel ID and the tunnel domain. If you supply credentials by hand, the other two are the tunnel token, kept secret, and a CA certificate that you generate and register yourself. If the stack provisions its own, they are the `fdrl_...` federation rule ID and your organization's UUID from `platform.claude.com/settings/organization`; that second mode is programmatic access.